The agent object of Claude Managed Agents (beta), created with `agents.create()`, owns five configuration fields: `model`, `system`, `tools`, `mcp_servers` and `skills`. In the Python SDK, with values elided and other arguments omitted:

```python
agent = client.beta.agents.create(
    model=..., system=..., tools=..., mcp_servers=..., skills=...
)
session = client.beta.sessions.create(agent=agent.id)
```

The session call references the agent. Passing `model`, `system` or `tools` as top-level fields of `sessions.create()` is a mistake. When one session needs different values, it overrides the agent configuration for that session.